**How large is this model's context window? Asking from PHP**

A script that has a Claude model ID in hand and wants the size of that model's context window can get the figure from the API. In the Claude API PHP SDK it takes two steps: fetch the one model by its ID, then read the property holding the window. The fetch is `$client->models->retrieve($id)`, and the property is named `maxInputTokens`.

```php
$id = 'claude-opus-5-6';
$contextWindow = $client->models->retrieve($id)->maxInputTokens;
```